**I'm new to this. When Claude builds a math check with the k12-check-for-understanding skill, can it reuse a good problem it retrieved, or tell me which curriculum it came from?**

It cannot copy the problem word for word, and it cannot name the curriculum. The skill's math reference, in Anthropic's k12-teacher-skills repository, includes a copyright rule with two parts. Claude must never reproduce retrieved problem text, contexts or teacher notes verbatim, and it must never name the curriculum, publisher or research source.

The rule covers those retrieved materials. The academic standard is handled differently: the `Standard` row of the check's meta block, its set of descriptive labeled rows, quotes the standard statement verbatim with its code.